**Interleaving is on for Claude Haiku 4.5. Is `budget_tokens` per thinking block or per turn, and how high can it go?**

It's per turn. When extended thinking interleaves, meaning Claude thinks between tool calls through the `interleaved-thinking-2025-05-14` beta, `budget_tokens` covers every thinking block in a single assistant turn together. Because of that, the usual requirement that the budget stay below `max_tokens` is lifted, and the budget may exceed it. The ceiling becomes the model's context window. Go past the context window and the Claude API answers with a 400 error. The 1,024-token minimum remains, and once interleaving is off the budget must again be less than `max_tokens`. Extended thinking as a whole is deprecated.